An IT consultancy bundles Claude API access into the contracts it signs with small manufacturers. Each manufacturer has an account number in the consultancy's billing system, and an engineer wants to supply that number along with the company name when registering the customer with Anthropic.

Registration means creating a user profile, which attributes requests to an end customer. In the Python SDK, `client.user_profiles.create` has arguments for these details:

```python
profile = client.user_profiles.create(
    name="Example Corp",
    access_type="passthrough",
    external_user_details={"reference_id": "cust-123"},
)
```

`name` takes a value such as the customer company's name; a company gets one profile, not one per employee. `access_type="passthrough"` is for a customer that buys API access from you. For a customer that uses your product, leave it out, and the default `application` applies. `external_user_details` is a dictionary that can carry a `reference_id`, here the account number. The returned ID still needs storing, because the call isn't idempotent.